**Why Claude did not start investigating on its own**

A bug report posted in a channel without `@Claude` may need real investigation, yet Claude Tag will not begin on it unless a person in that channel has said to pick up work of that type. This limit is part of the default **Respond automatically** option. Once such an instruction exists, Claude can open a working session, its mode for investigation, tool use, and longer exchanges, in the thread of the untagged message.